**Code review: preserved-thinking settings in an agent harness**

*Context:* the harness calls Claude Fable 5.2 through the Claude API. That model has preserved thinking, so each `thinking` block is bound to the system prompt, tools and messages before it. The harness uses a connector that re-lists its tools mid-session, which changes `tools` and invalidates later reasoning. The pull request deletes the line that sets `prefix_mismatch_behavior`, with the description "use the default for now, switch to `"error"` next sprint".

**Comment 1: restore the field.** An unset `prefix_mismatch_behavior` is never the right state. Defaults differ between models and between surfaces, and an absent value can leave the check recorded but unapplied. Please set `"error"` or `"drop_block"` by name.

**Comment 2: the plan for `"error"` is premature.** We measured the connector re-listing and have not fixed it. While that holds, production cannot run `"error"`. Use `"drop_block"`, which loses the reasoning after the edit and keeps serving.

**Comment 3: treat the connector as a decision.** A re-listing connector, like a definition change to a tool that keeps its name, has no natural append-only form unless we can use the `inline-tools-2026-09-15` beta. The rename-and-withdraw form is seldom worth doing. If the beta is not available to us, measure what the re-listing costs, choose the setting, and record the cause as measured and decided with both the setting and the cost. That record stops this thread from being reopened later.

**Comment 4: add logging.** Nothing here stores the outcome of the check. Log `input_transformations` entries from responses and log the 400 errors, whichever value we end up shipping.